**`worker.inputrc`: two lines and a location**

`worker.inputrc` is the file that `INPUTRC` names for a local worker of a self-hosted Claude Managed Agents server. It turns off completion, which would otherwise consume each tab character in the agent's `bash` commands:

```text
$include /etc/inputrc
set disable-completion on
```

Store it outside the working directory, where the agent's file tools could rewrite it. Two variables accompany it: `histchars=` keeps `!` from being treated as a history reference, and `HISTFILE=/dev/null` means the shell neither reads nor writes a history file.